**Q: Is there a minimum Claude Code version for putting more than a plain string inside a mod's `Button`?**

Yes: Claude Code v2.1.295 or later. A mod is a Claude Code plugin that can draw interface trees from a `ui.render` hook, and `Button` is one of the elements in those trees. The version requirement applies when the button's `children` prop holds anything other than a single string.

Before relying on richer children, note who will actually see them. The Desktop app draws the children, but the VS Code extension draws the button's `label` prop instead. Both apps have screen readers announce the button by `label`, which defaults to the text inside the children if you don't set it.